To keep users from losing unsaved changes, the Claude for Government web portal gives a warning before a browser session expires. If the session is nearing the maximum length set by the agency or organization, the warning offers no button to continue, and the user should save right away. If inactivity is the cause, the warning offers **Stay signed in**. Once a session has ended, the way back to the same page is **Reload**, followed by a new sign-in.